**Stopping a background task: which tool and which field**

To end a task that is running in the background, an agent built on the Python Agent SDK needs a way to say which task it means. The current way is an optional string holding the task's ID, passed in the input field `task_id`. An older optional field named `shell_id` is still part of the input shape but is marked deprecated. The built-in tool that receives these fields is `TaskStop`.

```python
# Current field in the TaskStop input
{"task_id": str | None}
```